Step 1 of the reg-gap-analysis skill in Anthropic's claude-for-legal privacy-legal plugin scopes the regulation before any diffing starts. One question it asks is whether the regulation applies, judged by jurisdiction (does the company have data subjects there?), by thresholds such as revenue, user count or data volume, and by sector carve-outs. Another is when it applies: the effective date, the enforcement date, which the skill notes is often later, and any phase-in.